List Skill Versions belongs to the beta Skills API on the Claude platform, and it lists the versions of a skill. The request is an HTTP GET to the skill's versions path. The only placeholder in that path is `{skill_id}`, the identifier of the skill whose versions are wanted.

```
GET /v1/skills/{skill_id}/versions
```

Create Skill Version shares this path but uses POST.